Leila Bui studies soil microbes for a graduate thesis, and her notebook is full of proteins that turned up in environmental samples with no names attached. She wants Claude to check them against what has already been sequenced in public archives, and she wants to be sure that asking questions can't change anything in the reference data.

The Claude marketplace lists a plugin called mgdb, short for metagenomic database, with the tagline "Explore proteins and genomes from public archives." It gives Claude access to a database of proteins drawn from genomes and metagenomes in public sequence archives. That access is read-only, so Claude can look things up and report them but cannot write to the database. Leila adds mgdb from its marketplace listing with the "Add to Claude" button.